`compact-2026-09-04` is the beta that puts the timing of conversation compaction in the developer's hands. A request that carries the `compaction` param returns a single `compaction` block, and that block replaces the messages it summarizes. In the Anthropic Python SDK, the tool runner created by `client.beta.messages.tool_runner()` (a loop that calls your tools automatically) handles this when you call `runner.compact_before_next_turn()`. The runner does not add the beta on its own, so include it when creating the runner. Here `search_docs` is a function decorated with `@beta_tool`.

```py
runner = client.beta.messages.tool_runner(
    max_tokens=1024,
    model="claude-sonnet-5-6",
    betas=["compact-2026-09-04"],
    tools=[search_docs],
    messages=[{"role": "user", "content": "Find every page that mentions rate limits."}],
)
runner.compact_before_next_turn()
```